A team migrating a Claude app to a cheaper setup often reaches first for the delete key, reasoning that fewer words mean a smaller bill. Measured results point elsewhere. Cost grew with what the prompt caused Claude to do, and cached text that caused nothing added very little. The productive question is therefore "which lines make Claude repeat work or take steps it did not need?" Those lines are the action-triggering instructions, and finding them takes priority over shortening the prompt's wording.